# Practice problems: workspace permissions on Claude Platform on AWS

Claude Platform on AWS controls access with AWS IAM actions in the `aws-external-anthropic` namespace. Try each problem before reading its answer.

**1. A teammate wants to archive an unused workspace without writing code against the Admin API. What are the options?**

*Answer:* The AWS Console can create, update and archive workspaces. The Claude Console can as well, provided the teammate has the Admin role.

**2. List the actions for a CI/CD role that provisions and manages workspaces but must not run models.**

*Answer:* Allow `CreateWorkspace`, `GetWorkspace`, `ListWorkspaces`, `UpdateWorkspace` and `ArchiveWorkspace`. Leave inference actions such as `CreateInference` and `CreateBatchInference` out of the policy.

**3. This statement is meant to let a role enumerate workspaces. Find the error.**

```json
{
  "Effect": "Allow",
  "Action": "aws-external-anthropic:ListWorkspaces",
  "Resource": "arn:aws:aws-external-anthropic:us-west-2:123456789012:workspace/wrkspc_01AbCdEf23GhIj"
}
```

*Answer:* `ListWorkspaces` is account-scoped, as is `CreateWorkspace`. Naming a workspace ARN does nothing for either action. The fix is `"Resource": "*"`.

**4. A workspace already has a Deny on `CreateFile` and `CreateBatchInference`. It must never hold files or batches. Which actions join the Deny?**

*Answer:* Seven more, since the existing Deny stops creation and nothing else. For files, add `aws-external-anthropic:GetFile`, `aws-external-anthropic:ListFiles` and `aws-external-anthropic:DeleteFile`. For batches, add `aws-external-anthropic:GetBatchInference`, `aws-external-anthropic:ListBatchInferences`, `aws-external-anthropic:CancelBatchInference` and `aws-external-anthropic:DeleteBatchInference`. A Deny-only policy grants nothing, so an Allow policy such as `AnthropicInferenceAccess` must remain attached for the principal to run inference.